Argo CD and `kubectl apply` installs of a Claude Enterprise MCP tunnel are stopped with the Helm commands minus `helm uninstall` and the `&&` before it. On Argo CD, turn off automated sync first.

```bash
kubectl -n mcp-tunnel scale deployment/mcp-tunnel --replicas=0
kubectl -n mcp-tunnel wait --for=delete pod --timeout=330s \
  -l app.kubernetes.io/instance=mcp-tunnel,app.kubernetes.io/component=gateway
```

When the pods are gone, delete this install's Application on Argo CD. With `kubectl apply`, delete the resources in this install's manifests from the cluster.